Baseline results are in for a product-description writer on the Claude API. The tuning cases average 55% and the held-out cases average 80%. The developer is ready to begin round 1 of a hillclimb, the cycle of revising the prompt and re-scoring.

That gap needs checking first. Train and test should be the same population, so their baseline means should agree within noise. If 55% and 80% differ by more than noise explains, he re-draws the split before round 1, at random and stratified by `tags[0]`, the first tag on each case.

He may worry that a random train set wastes effort on descriptions that already pass. The analyzer, the step that studies results and proposes fixes, can still focus on the failures within train. The rule governs how cases are assigned to each set, and it leaves the analyzer free to prioritize.